Rafael's agency took over a client site built on a very old framework version, and every build prints deprecation warnings. He has to move it forward in manageable steps. The claude-automation-recommender skill, from Anthropic's claude-code-setup plugin, recommends a migration-helper subagent (a specialized Claude instance with its own context window) for framework or version migrations. The triggers are a very old framework version that needs a major upgrade, deprecation warnings that signal breaking changes, or planned refactoring with architectural changes. The template plans and executes migrations incrementally, using Read, Write, Grep, Glob and Bash. Among the skill's eight subagent templates, it alone is set to opus; the other seven use sonnet. The reason given is that migrations need complex reasoning.